**Q: Which stop reasons keep the C# tool runner going?**

Three of them: `tool_use`, `pause_turn` and `compaction`. The stop reason is the response field that says why Claude ended its turn, and in the C# SDK's tool runner (beta), any other value ends the loop. That includes `max_tokens`. The exit happens even if your loop body called `SetParams()` or `PushMessages()` on that turn, so a state change cannot force an extra request.

The practical rule is to modify state only on turns that stopped with `tool_use`:

```csharp
await foreach (var message in runner)
{
    if (message.StopReason != "tool_use")
    {
        continue; // leave state untouched
    }

    // Run the tool, then push the assistant turn and the tool result.
}
```